Someone who writes a new prompt and expects the browser to keep it, along with the response, will find that neither is saved in certain Claude Platform workspaces. The **Share** and **History** options are off there too. That is how the Playground in the Claude Console behaves when the workspace uses the organization's key through customer-managed encryption keys (CMEK).